From setup to archiving, requests that touch where a Claude Console workspace's data is stored need an `org:admin` access token by default in the Admin API. Under `/v1/organizations`, creating, changing or activating the storage uses `POST /external_storage`, `POST /external_storage/{external_storage_id}` or `POST /external_storage/{external_storage_id}/activate`. Setting it on a workspace, or setting human review, uses `inference_data_privacy` on `POST /workspaces` or `POST /workspaces/{workspace_id}`. Archiving a workspace that has the storage attached uses `POST /workspaces/{workspace_id}/archive`. All are sensitive actions involving External Storage or human review.